**Claude in Chrome sorted my Google Drive into folders. What cleanup can I ask for next in the same chat?**

Three follow-up prompts fit well. After you confirm which version of each duplicate to keep, Claude in Chrome can move the extra copies to the trash, in bulk or one at a time. Check its flagged list beforehand, since it may not ask again for each file. You can also have it move everything not opened in over a year into an Archive folder, which clears your main view without deleting anything. Finally, it can replace generic names like "Document (3)" or "Screenshot 2023-04-12" with descriptive ones based on what each file contains, making later searches easier.